A chess-coaching platform keeps a hand-edited text file of agent identifiers for its audit script, and the file is always one agent behind. The maintainer wants the script to ask for the identifiers itself.

On a list endpoint of the `ant` CLI for the Claude API, `--transform id -r` emits one bare ID per line, a shape that composes with `xargs`:

```sh
ant beta:agents list --transform id -r | xargs -n 1 ant beta:agents retrieve --agent-id
```

When a few results are enough, `--max-items N` bounds the result set without piping through `head`:

```sh
FIRST=$(ant beta:agents list --transform id -r --max-items 1)
```

List endpoints in `ant` paginate automatically. The similar-looking `--limit` flag only sets the server page size, so `--max-items` is the one that caps the total.